Dmitri runs the backend that issues credentials for his company's interview-recording bot. The Windows team tells him that Zoom is rejecting the token that his service produces, and he needs to know what to inspect.

When `SDKAuth` in the Zoom Meeting SDK for Windows returns `AUTHRET_JWTTOKENWRONG`, the JWT token used for authentication is invalid. The Windows reference in the Zoom plugin, from Anthropic's knowledge-work-plugins repository, names three things to verify. The token must be generated correctly with the SDK Key and Secret. Its expiration timing must be right, which means checking the `iat` and `exp` values. The meeting number in the JWT must also match the meeting number in the join request.

Dmitri can check the first two in his own service. For the third, he compares the token with the number that the bot sends when joining. The reference points to its `authorization.md` file for JWT generation.